A freelance IT consultant keeps an inventory of every integration that his client, a catering company, plans to use with Claude. For each one he records the exact names of the tools it provides. The next row in his spreadsheet is for the link to the client's Zoho Analytics data.

The names he needs are on the Zoho Analytics Cloud listing in the Claude marketplace, at claude.com/marketplace/plugins/zohoanalytics. The listing covers the Zoho Analytics MCP connector, which it describes as enabling AI assistants to interact with business data and analytics using natural language. Under the heading "Tools", it names four:

- `ZohoMCP_executeTool`
- `ZohoMCP_getFeatures`
- `ZohoMCP_getSchema`
- `ZohoMCP_listTools`

All four names begin with the prefix `ZohoMCP_`. He copies them into the inventory with the capitalization shown and enters four as the tool count for the connector.